The `cma-server` log is the first stop when the `database` readiness check fails on a self-hosted Claude Managed Agents server in the development Compose stack. It shows whether the database rejected the server's login or an open connection broke.

```bash
docker compose logs -f cma-server
```

The log may show neither event. In that situation, move on to connectivity and check that the server can reach the database.